Mei runs a tutoring agent that reasons through physics problems with students for an hour or more. It calls few tools, but she has extended thinking turned on, and the model's reasoning blocks take up space as the session goes on.

Claude's context editing has a strategy for this content: thinking management, identified as `clear_thinking_20251015`. It manages extended thinking blocks automatically, and context editing's triggers and retention policies are configurable. One condition applies: the strategy requires thinking to be enabled. Mei's tutor meets that condition, but a second agent of hers that runs without thinking does not. For an agent whose context fills with old tool results, the matching strategy is tool use clearing, `clear_tool_uses_20250919`. The Claude Cookbook notebook "Memory & context management with Claude Sonnet 4.6" describes both strategies.